Three moments in Claude Code trigger parts of the Diversion plugin, a Claude marketplace plugin that connects conversations to commits. The start of a session is handled by `SessionStart`, and the end of a session by `SessionEnd`. For the point just after a tool call, the plugin's marketplace listing names `PostToolUse`.